Counting calls alone does not describe the whole per-minute allowance on the Claude API, because tokens are counted as well. An organization's usage tier, the level that groups its limits, fixes a maximum number of requests in each minute and a maximum number of tokens in each minute. The first measure is abbreviated RPM, for requests per minute, and the second is TPM, for tokens per minute.